**If etoro has AI writing so much code, what stops an agent's change from going straight to production?**

Several gates do, according to Anthropic's case study on etoro's use of Claude. Code merges through human review. Automated code review checks each pull request for gaps against the spec. Agent changes run through a gated lane, so nothing takes effect without approval. New agents pass the same gate: each one is code in etoro's repository, and the engineering team signs off through a pull request that must pass CI. Every production deploy also needs agents to test the release. One part is looser than the rest. What an agent learns stays more fluid, because its memory changes as it works.